**Q: Couldn't I reply to Claude's other tool call now and send the answer to `wait` later, when both came in the same response?**

No, because on the Claude Messages API a single `user` message answers every tool call of a response. If you hold the `wait` call, meaning that you leave it unanswered until an async result is ready, the other tool's first result is stuck behind it. So when `wait` shares a response with another tool call, skip the hold and answer the calls together. The rule also covers a server tool call or an MCP connector call that has no result. If a call is still running and you have no late result to include, Anthropic's recommended answer is `No news. The wait ended after 0 seconds.`